**I just became an admin for our Claude Enterprise account, and someone mentioned Smart Reports MCP. What does it actually let me do? Can I line it up with our CRM numbers?**

Yes, that comparison is part of what it offers. Smart Reports MCP lets Claude Enterprise admins ask Claude, in a regular chat, how their organization uses Claude. You can then compare those answers with data from your own connectors, and Anthropic gives a CRM as its example of such a connector. The feature was announced in beta on Dec 17, 2026 for eligible Claude Enterprise organizations, and it is off by default, so it has to be turned on before you can use it.